Server-managed settings deliver Claude Code policy from the claude.ai console or a gateway, but some sessions skip them. If `DISABLE_TELEMETRY` is set only there, those sessions can keep sending telemetry to Anthropic. One example is a developer who sets a custom `ANTHROPIC_BASE_URL` in a shell or in user settings. To turn telemetry off on developers' machines, the administrator also delivers the variable through MDM or a managed settings file:

```json
{
  "env": {
    "DISABLE_TELEMETRY": "1"
  }
}
```